# Three Roadmap Formats Compared

The roadmap-update skill in Anthropic's Product Management plugin describes several roadmap frameworks. Three are compared here as the skill characterizes them. OKRs are Objectives and Key Results.

| | Now/Next/Later | Quarterly Themes | OKR-aligned |
|---|---|---|---|
| Organized by | Three time horizons | 2-3 themes per quarter | The team's OKRs for the period |
| Initiatives appear under | A horizon | A theme | The Key Result they will move |
| Strength | Avoids false precision on dates | Makes it easy to explain why you build what you build | Clear accountability between what is built and what is measured |
| Suited to | Most teams, most of the time | Showing strategic alignment | Organizations that run on OKRs |

**Now/Next/Later.** The skill calls this "the simplest and often most effective roadmap format" and finds it especially good for communicating externally or to leadership. Now covers the current sprint or month and holds committed work, with high confidence in scope and timeline. Next spans the next 1-3 months and holds planned work that is scoped and prioritized but not started; confidence is good about what, lower about exactly when. Later reaches 3-6+ months out and is directional, made of strategic bets whose scope and timing are flexible.

**Quarterly Themes.** Each theme is a strategic area of investment, such as "Enterprise readiness", and should map to company or team OKRs. The skill recommends the format for planning meetings and executive communication.

**OKR-aligned.** Every initiative is listed with its expected impact on its Key Result, which helps ensure that each one has a "why" tied to measurable outcomes.